Claude Fable 5 showed more reach on open-ended analysis in testing by the finance AI company Hebbia, as reported on July 13, 2026. It reasoned from a wider cross-section of the data and arrived at conclusions that the Hebbia team thought were worth a closer look. Researcher Joe Renner traced this to how the model holds a long task together: it keeps every part of a request in view, prompts its own sub-agents and tools so the right facts come back, and grounds each claim in the source rather than inferring it.